When you are writing a new custom command for Claude Code, create a skill, a folder like `.claude/skills/deploy/` with a `SKILL.md` inside, since that format can carry supporting files alongside the instructions. Existing single Markdown files under `.claude/commands/` continue to run, so nothing forces a rewrite. Their frontmatter matches what skills accept, apart from the `name` and `paths` fields. Those older files are known as command files.